Leaving `speed` out of a request is the correct way to get faster output from Claude Opus 5.5 on Microsoft Foundry, provided the request is addressed to a deployment of the model whose ID carries the `-fast` ending. The deployment sets the speed. This route uses the Messages API and applies to Microsoft Foundry (hosted on Azure), where Claude Opus 5.5 is the sole model with fast mode; Claude Fable 5.2 and Claude Mythos 5.2 are not listed under Azure hosting.